**Reference sheet: tools of the Evernote plugin**

The Claude marketplace listing for the Evernote plugin names the tools exposed by the Evernote MCP server, the server that connects an Evernote account to AI tools. The listing gives them alphabetically. They are grouped here by the kind of object in each name.

*Search.* Six tools handle search:
- `search_notes`
- `search_notebooks`
- `search_spaces`
- `search_tags`
- `search_tasks`
- `semantic_search`

*Notes.* The note tools include six names, covering creation, retrieval, editing, deletion, restoration and moving:
- `create_note`
- `get_note`
- `edit_note`
- `delete_note`
- `restore_note`
- `move_notes`

*Tasks.* Apart from `search_tasks`, the task tools include `create_task`, `get_task` and `delete_task`.

*Notebooks.* Three tools act on notebooks: `create_notebook`, `rename_notebook` and `move_notebook`.

*Spaces.* The listing shows `create_space` and `get_space`, in addition to `search_spaces`.

*Tags.* Tags have `create_tag` and `edit_tag`, in addition to `search_tags`.

*Attachments.* The server can download files attached to notes and upload new ones. Its two attachment tools are `get_attachment` and `finalize_attachment`.

Some patterns make the names easier to recall. Five object types have a `create_` tool: note, notebook, space, tag and task. The same five have a `search_` tool whose name uses the plural. The `get_` tools cover attachments, notes, spaces and tasks. The two move tools differ in number, because `move_notes` is plural while `move_notebook` is singular. Among the listed names, `delete_` appears for notes and tasks, and `restore_` appears for notes.